**`ScheduleWakeup` with `stop: true`**

`ScheduleWakeup` is the tool Claude calls in Claude Code to end a self-paced `/loop` by itself. Self-paced means the loop was started without an interval, so Claude chooses the delay between iterations. Once the task is complete, Claude can call the tool with `stop: true`, and the pending wakeup is cancelled immediately.